The Oxford Economics MCP connector's listing in the Claude marketplace tells readers how to arrange access. It directs them to contact Oxford Economics about upgrading their organisation's account for MCP access, and it gives this address for doing so: https://www.oxfordeconomics.com/ai-data-solutions/. The connector brings Oxford Economics research, reports, data, and forecasts into Claude.